**Q: I run a shop on Commerce Layer and I use Claude most days. Is there something in the Claude marketplace that connects the two for sales data?**

Yes. Look for Commerce Layer Metrics, a plugin listed in the Claude marketplace at claude.com/marketplace/plugins/commerce-layer-metrics. It provides the Commerce Layer Metrics MCP server, and the listing has an "Add to Claude" link for adding it. The listing also calls it the Metrics Local MCP Server: a server that exposes a set of tools for interacting with the Commerce Layer Metrics API. Those tools cover your organization's order, return and cart history, with names such as `orders-search`, `carts-stats` and `returns-breakdown`.